`stop_reason: "schema_enforcement_failed"` tells a Claude API client to discard the response. Claude Opus 5.6 and Claude Sonnet 5.6 return it when structured output never matches its JSON schema. In such a response, `content` can be empty and the JSON can be cut short. Any tool calls that the response contains must not be run.